**Recognizing a plugin marketplace record**

An ID prefixed `marketplace_`, such as `marketplace_01HxQ3v9KpZ2mTn8RwLc4Ys7`, identifies a plugin marketplace in the Claude API's Plugins API (beta, Claude Enterprise only). The record carrying it also has a `name` fixed for as long as the marketplace exists, an RFC 3339 creation time in `created_at`, an `owner` that is the organization or an individual member, and the constant `type` value `plugin_marketplace`. That record is a `BetaPluginMarketplace`, and `GET /v1/organizations/plugin_marketplaces` returns an array of them under `data`.